A warehouse inventory assistant calls a database function, and now and then the query times out. The developer's loop catches the exception and sends nothing for that call, leaving Claude's request unanswered.

The Claude API has a way to report this. For a client tool, meaning one that your own code runs, each `tool_use` block needs a matching `tool_result` block even when the tool failed. Set `is_error` to `true` on that block in two cases: the tool failed, or the call was invalid.

```json
{
  "type": "tool_result",
  "tool_use_id": "toolu_01A09q90qw90lq917835lq9",
  "content": "Inventory query timed out. Try again with a single SKU.",
  "is_error": true
}
```

The block goes in the `user` message that directly follows the assistant's tool call, and `tool_use_id` repeats the `id` of the failed call.